**Q: How do I figure out which jump hosts to put in Claude Desktop's SSH allowlist?**

Open a terminal on a user's device and run `ssh -G` with a host that users connect to:

```
ssh -G build01
```

Look for a `proxyjump` line, or a `proxycommand` line written as `ssh -W %h:%p <host>`. Run `ssh -G` with each jump host on that line, leaving off any `:port`, and note the printed `hostname`. If the first jump host's output has either kind of line, repeat the lookup for it; ignore such lines for later jump hosts. Add each hostname, or a covering wildcard, to the `sshHostAllowlist` that applies on the device, then have users quit and reopen Claude Desktop. Version 3.1623.0 or later checks these hosts. List only those where users may also run sessions.